Before launch, the developer of a vinyl-record trading site lists what the site will keep when collectors register through Claude, namely a name and an email address, and asks what obligations come with them.

Those values are examples of Sign-In Data, and Section 2 of Anthropic's Linked Identity Terms sets the duties for a developer who uses Sign in with Claude, a beta service:

* Maintain a privacy policy that covers Sign-In Data.
* Present that policy, together with the site's own terms, to the collector before creating an account for them.
* Delete Sign-In Data within 30 days after the collector's account with the site closes, or at the collector's request, unless law requires keeping it.

The registration flow therefore shows both documents before the account is created, and both account closure and a collector's request need to lead to deletion.